**Q: How do I tell whether Code Review dropped one of my skill includes? Does the check run flag it?**

In several cases, yes. Claude Code's Code Review counts a skill line in the check run's message about skipped include lines when it breaks one of these rules:

* **File**: `SKILL.md` is a regular text file, with no symbolic link in its path
* **Size**: 30,000 bytes or less
* **Count**: at most eight skill lines
* **Blocks**: the line is outside code fences, with no unclosed HTML comment or `<pre>`, `<script>`, `<style>`, or `<textarea>` block above it

A `.claude/skills/<folder>/SKILL.md` path that matches no file is also skipped and counted, whereas an unmatched file name at the repository root goes unreported. The message shows up only when the review applies `REVIEW.md` from a protected branch.